# A pairing session: deleting an imported Claude Tag channel

Priya, new to the platform team, is removing a Slack channel from Claude Tag with Anthropic's Terraform provider. The provider calls the Claude Tag API, which is in beta and limited to Claude Enterprise organizations. Marcus reviews over her shoulder.

**Priya:** We imported this channel. Terraform never created it, so destroying the resource just drops our copy, right?

**Marcus:** No. Who set the channel up makes no difference. The destroy deletes its settings, sessions, memory, and other Claude Tag data, and there's no undo.

**Priya:** We do want it gone. Do I delete the block?

**Marcus:** That comes second. The resource has deletion protection, so apply this first:

```hcl
resource "anthropic_beta_claude_tag_slack_channel" "launch" {
  slack = {
    workspace_id = "T01ABCD2EFG"
    channel_id   = "C0123456789"
  }

  deletion_protection = false

  settings = {
    enabled = false
  }
}
```

`deletion_protection` goes beside `settings`, not in it. Keep your other settings in that block, because Terraform clears those you leave out, apart from the reply mode.

**Priya:** The channel never turned Claude on itself. Why `enabled = false`?

**Marcus:** Our workspace turns Claude on, and the channel inherits that. The API usually refuses a removal while Claude is on, inherited or not. The exception is a restricted compliance configuration, where removal works with Claude on and you don't touch `enabled`.

**Priya:** Applied. Now the delete?

**Marcus:** Two things come before it. Open the channel in claude.ai, since removal also deletes configuration that Terraform doesn't show, like the channel's list of plugins. Then export any transcripts we must keep. They identify the channel by its agent ID, so look for that. After that, delete the resource block and run `terraform apply` again.